**Q: If a tool parameter is optional, is its `Mcp-Param-` header optional too?**

Not once the argument is supplied. MCP SEP-2243 (created 2026-02-04) lets a tool mark a parameter with `x-mcp-header` so that clients on the Streamable HTTP transport mirror its value into an HTTP header. When an optional parameter with that mark is provided in the arguments, the client MUST include the matching header. For an optional `region` parameter marked `"x-mcp-header": "Region"` and called with `"region": "us-west1"`, the request carries:

```
Mcp-Param-Region: us-west1
```

The client leaves the header out when the parameter is missing from the arguments or its value is null.